Medidata is listed as a plugin in the Claude marketplace on claude.com. Its listing describes Medidata's MCP as providing tools in two areas. The first, Platform Help, is for querying Medidata's platform documentation. The second, Predictive Site Ranking, is for Intelligent Trials customers who want to predict which clinical trial sites align with enrollment goals during protocol planning. The listing includes an "Add to Claude" link.